# Briefing: Genspark as a Claude Customer

**Product.** Genspark is an AI workspace for non-technical knowledge workers. A single prompt produces slides, spreadsheets, documents, design posters or websites. At the center of the product is the Super Agent, which uses Claude to coordinate more than 150 specialized tools in response to whatever a user asks for.

**Revenue.** Anthropic's customer story on Genspark gives two figures. Its summary says that the company surpassed $250 million in annual recurring revenue after pivoting to the Super Agent in early 2025. Its discussion of outcomes says that the Super Agent helped Genspark grow past $200 million in annualized revenue.

**Uses that nobody planned.** The story reports three cases that users invented themselves:

- A New York real estate analyst produced investor pitch decks in hours, work that used to take weeks of multi-person research, and started winning contracts away from larger firms.
- Japanese seafood industry CEOs used Genspark to analyze domestic demand and source new leads.
- One customer had Genspark's agent resign from a job that he found too uncomfortable to quit in person.

**The company's bet.** Genspark put its bet on a billboard along US-101 in San Francisco: a three-day work week. The premise is that AI can take over busywork such as aligning slide bullets, building pivot tables and formatting documents, which leaves people time for what they value.

**Stated goal.** Co-founder and CTO Kay Zhu framed the aim in terms of Claude Code, Anthropic's agentic coding tool. "We want to bring the Claude Code experience that software engineers have to all white-collar workers," he said. In his view the distribution of the latest AI capability is "super uneven," since a lot of people haven't experienced it yet.